Amara volunteers as webmaster for her town library. Claude has produced a draft events page, but she has no designer to consult. She can't tell whether another arrangement would be better, why the calendar sits where it does, or whether patrons with poor eyesight could use the page.

The chat in Claude Design, which sits beside the canvas showing her draft, can address each doubt. To compare options, she types "Show me 2–3 alternative layouts for this page." To understand the calendar's placement, she asks Claude to explain its design decisions. She can also ask it to suggest improvements or to review the design for accessibility. The first generation is only a starting point, and chat is the tool best suited to broad changes that affect the overall design.